Every morning, a freelance developer named Omar moves his `.env` file out of the project folder before launching Claude Code, then moves it back to run the app. The file holds his API keys, and he'd rather they never appear in a conversation.

Claude Code reads only the files it needs for a task and does not scan the whole repo. For a hard block on particular files, it supports a Read deny rule, a permission entry that forbids reading matching files. Omar adds one in `.claude/settings.json`, for example:

```
"Read(.env*)"
```

A denied file can't be read even if he asks for it by accident. The `.env` file can stay in the project folder, and the daily shuffle ends.